Prompt caching works only when the message prefix structure is identical between requests, so every turn in the Claude Cookbook's instant compaction example (Anthropic Python SDK, `claude-sonnet-4-6`) sends its history in a consistent list format with `cache_control` on the last user message. After the call, `response.content[0].text` joins the history under the `assistant` role. The helper that prepares the messages is `add_cache_control`, and `InstantCompactingChatSession` applies it inside its per-turn request, which allows up to 3500 output tokens:

```python
MODEL = "claude-sonnet-4-6"

client.messages.create(model=MODEL, max_tokens=3500, system=self.system_message, messages=add_cache_control(self.messages))
```